**Q: Am I right that Claude Cowork drafts at Brainlabs are tailored to the individual writer and not only to the company's house style?**

Yes, both are used. The media agency preloaded Claude Cowork with its style guide and with each person's individual writing style. Anthropic's case study reports that drafts come out around 80% of the way there in Brainlabs' voice, so people aren't starting from a blank page. The effect is agency-wide, since writing is a daily part of almost everyone's job at Brainlabs. Global CEO Dan Gilbert said: "That's a real quality lift, especially for people whose core job isn't writing."